**The agent needs a CSV, and the sandbox is yours**

Picture a Claude Managed Agents (beta) agent that should summarize a sales CSV, with its tools running in a self-hosted sandbox. Adding the CSV to the session as a `file` resource fails: self-hosted environments refuse that resource type, and the API returns a 400 error saying that `resources` are not supported with self-hosted environments. The supported route for per-session input files on a self-hosted environment is to stage files for the session.